# Side by side: the main app and the test app for Claude connector sign-up

Building sign-up with Claude into a connector (in beta) involves two OAuth apps in the Claude Console: one for real users, and one for a test server. The test server is a copy of the connector and its authorization server that the connector's listing doesn't use.

| | Main app | Test app |
|---|---|---|
| Serves | The product and its connector together | The test server |
| Origin | The product's existing app for signing in with Claude, or else a new one | Created separately |
| Client type | A confidential client if newly created | The same type as the main app |
| Redirect URI | Points to the developer's authorization server | The test server's redirect URI |

**Why the main app is shared.** A person's identifier, `sub`, differs from one app to the next, so splitting product and connector across two apps can create duplicate accounts. A separate app for Linked billing doesn't change the choice: the existing sign-in app is still the one to open.

**Redirect URIs.** If no registered URI on the main app points to the authorization server, add one on the **Settings** tab and click **Save changes**. When the app is live, this can start a review, during which sign-in can be limited to test users.

**Client authentication.** A confidential client must be configured to accept the authorization server, which authenticates as the app with something like a client secret or client assertions from AWS, Google Cloud or Kubernetes. The test app is set up the same way.

**Client ID and publishing.** The test server receives the test app's client ID, and publishing the test app isn't necessary.